**Q: I thought every entry in `plugin_errors` meant my plugin was broken, but I got `marketplace_host_timeout` on one that looks fine. Do I need to change it?**

Not for that code. In a Claude Plugins API marketplace validation report (Claude Enterprise only), `plugin_errors` lists plugins a synchronization would skip, and six `error_code` values there call for repeating the same request later:

- `marketplace_host_rate_limited`
- `marketplace_host_server_error`
- `marketplace_host_timeout`
- `marketplace_host_unreachable`
- `marketplace_repo_access_denied`
- `marketplace_sync_transient_fetch_budget_exhausted`

Yours is on that list, so try again after a while. A code outside it usually does mean a fix is needed, and the entry's `error` field describes what. The set of codes may grow, so expect unfamiliar ones.